**Starting from one slow task**

A single task that slows a seller down is the recommended starting point for building a sales tool with Claude. The seller opens Claude Code, picks out that one task, and then asks Claude how a solution could be built. This advice was addressed to sellers unsure whether they could make tools like those used by Anthropic's sales team. It came from the person who built those tools, Jared Sires, as reported by Anthropic in June 2026.